**`_request_id` is missing after switching to streaming**

*Anthropic TypeScript SDK. Moved from `client.messages.create()` to `client.messages.stream()`, and the final message no longer has `_request_id`. Where did it go?*

It is on the stream, under a different name. `_request_id`, the ID taken from the `request-id` response header, exists only on the top-level object that a method returns. Nested objects lack it, and so do messages assembled from a stream.

With `client.messages.stream()`, read `stream.request_id`. You can do that inside a `text` event handler or once `await stream.finalMessage()` has completed:

```typescript
import Anthropic from "@anthropic-ai/sdk";

const client = new Anthropic();

const stream = client.messages.stream({
  max_tokens: 1024,
  messages: [{ role: "user", content: "Hello, Claude" }],
  model: "claude-opus-5-6"
});
await stream.finalMessage();
console.log(stream.request_id);
```